How can a developer tell whether a projected prompt-caching saving for a Claude API agent is plausible? Anthropic's published runs give a reference point: agent loops with high cache hit rates cost several times less. A projection well beyond that deserves a recheck of its inputs before it goes into a report. The several-fold reduction depends on a high hit rate, and the up-to-date numbers are kept on the Cost Optimization page. This benchmark is the published agent-loop range.